**I'm tidying up after a Claude Managed Agents prototype and have a test vault I no longer want active. Which PHP method archives it?**

The method is `$client->beta->vaults->archive`. A vault is the Managed Agents object that stores credentials for MCP servers, and the Anthropic PHP SDK keeps vault operations under `$client->beta->vaults`. Pass the vault's ID, which starts with `vlt_`, as a positional argument:

```php
$vault = $client->beta->vaults->create(
    displayName: 'Alice',
    metadata: ['external_user_id' => 'usr_abc123'],
);

// Later, when the prototype is finished
$client->beta->vaults->archive($vault->id);
```

Check which ID you pass. The `archive` call takes `$vault->id`, the ID returned when the vault was created, and not the ID of a credential stored inside it.